**Q: I assumed Claude Desktop on 3P needs WSL on Windows for its sandbox, so I was about to install it inside my Linux distro. Which steps do I follow?**

Skip that plan and run the Windows app. Claude Desktop on third-party (3P) doesn't require Windows Subsystem for Linux (WSL), and there is no way to install it inside WSL.

The sandbox for tasks, which is the VM where the agent runs code against your attached folders, relies on the operating system's built-in virtualization. The readiness check verifies that virtualization. If your files live inside WSL, you can still reach them by mapping the distribution's UNC path to a drive letter or by copying them to a local Windows folder.